The General Legal connector for Claude gives users five capabilities with the law firm General Legal. They can:

- start a matter from a question or a document
- securely upload contracts and documents
- track review status across their matters
- message their attorney in the matter thread
- download reviewed, released versions